Database migration scripts at a logistics startup are drafted by this Python call to the Messages API, which has reasoning switched off:

```python
client.messages.create(
    model="claude-sonnet-5",
    max_tokens=4096,
    thinking={"type": "disabled"},
    output_config={"effort": "high"},
    messages=[{"role": "user", "content": "..."}],
)
```

Claude Sonnet 5.6 rejects that `thinking` value with a 400 error, so the engineer changes four arguments:

```python
client.messages.create(
    model="claude-sonnet-5-6",
    max_tokens=20000,
    thinking={"type": "adaptive"},
    output_config={"effort": "low"},
    messages=[{"role": "user", "content": "..."}],
)
```

Adaptive thinking lets the model determine when and how much to think, and it is the only kind Claude Sonnet 5.6 accepts. Effort drops from `high` to `low` to minimize thinking. The limit grows by about 16,000, the amount for coding work, because thinking uses output tokens. A `claude-sonnet-5-5` request with `thinking={"type": "between_tools"}` migrates to the same result.